**Q: New to this. When Claude uploads a file to my MCP server's storage, can the upload URL point straight at the user's destination folder?**

Point it at staging instead. In the experimental MCP file extension that Claude connectors use (`io.modelcontextprotocol/files`), an upload takes two tool calls, and the bytes travel to your storage between them. Each upload URL that you return on the first call should lead to its own randomly named place in a staging location. That place takes one write and enforces the size that was declared for the file.

Show no staged file to users until Claude's second call succeeds. On that call, your server checks the file, copies it out of staging, and runs the tool.